A game studio's incident timeline tool expects numeric timestamps, and a developer has been pasting date strings into the time column. The records are Security posture activities from Anthropic's Compliance API, which the studio converts to Open Cybersecurity Schema Framework (OCSF) 1.6.0 events before storing them.

The mapping fills three time attributes. For `time`, convert the activity's `created_at`, an RFC 3339 string, to milliseconds since the Unix epoch and truncate to a whole number. For `metadata.original_time`, copy the same `created_at` string unchanged. For `metadata.logged_time`, use the moment the studio stored the activity (its `stored_at` value), also in milliseconds since the Unix epoch.

This excerpt has sample values:

```json
{
  "time": 1794495872517,
  "metadata": {
    "original_time": "2026-11-12T15:04:32.517208Z",
    "logged_time": 1794495910000
  }
}
```

The string keeps its full precision, while `time` stops at the millisecond.